**Messages between Claude Code sessions on one machine**

Claude Code sessions sharing a machine gained the ability to message each other on Bedrock, Vertex and Foundry, and with telemetry disabled, in release 2.1.248. Replies follow a rule that matters for subagents: if a subagent writes to another session, any answer arrives in the parent session's conversation and not at the subagent. Since 2.1.248 the result of the send states this. The feature is cross-session messaging, carried by `SendMessage` and `ListAgents`.